**Q: Above-level science extensions in `k12-lesson-differentiation`: what qualifies?**

Rule R7 in the science reference of Anthropic's `k12-lesson-differentiation` skill says a real extension for above-level students requires at least one of six things:

1. Engineering application
2. A counter-phenomenon or anomalous case
3. Quantification, for grades 3+
4. A forward PE preview, where PE means Performance Expectation and the preview looks to the next one
5. Scientific argumentation
6. A societal/ethical dimension, for grades 6–12

One of the six is enough to meet the requirement. Two carry grade conditions: quantification applies from grade 3 up, and the societal/ethical dimension applies in grades 6 through 12. The other four are listed without a grade restriction.